A crop-planning service runs on a network known for cutting connections that go quiet. Before shipping, its developer wonders whether to write low-level socket code so that slower Claude requests survive the silence.

The Anthropic Python SDK already sets a TCP socket keep-alive option. TCP keep-alive is a socket setting aimed at idle connections, and the SDK uses it to lessen the impact of idle connection timeouts on some networks. A plain `Anthropic()` client has it with no configuration.

A developer who needs different behavior can override the setting by passing a custom `http_client` option when creating the client.

Keep-alive reduces the problem without promising to remove it. For longer-running requests the crop-planning service should still consider the streaming Messages API, and it should avoid a large `max_tokens` value on non-streaming calls.